**Relative references in an MCP-served `SKILL.md`**

Relative references inside a `SKILL.md` served over the Model Context Protocol (MCP) resolve against the skill's root directory, exactly as on a filesystem, according to the host sketch in SEP-2640 (Skills Extension, created 2026-04-23). So `references/GUIDE.md` becomes `skill://<skill-path>/references/GUIDE.md`. The host application makes sure the model knows the skill's server and base URI, for example by stating both in the result of the `read_skill` loading tool. If the skill's entry carries a `resources` array, the host verifies each such read against it.